`uprof_` IDs are what a developer sends to attribute Claude API requests to an end customer, someone who uses Claude through the developer's product. Each ID comes back from creating a user profile:

```
POST /v1/user_profiles
```

That creation step happens once per end customer. From then on, the returned ID goes on every request made for that customer. The ID is opaque, so none of the details supplied for the profile are held in it.